**New to the Claude API. Does Claude remember its own reasoning from turn one when I send turn five, or is that my job?**

Part of it is your job. Claude's reasoning comes back as thinking blocks inside the assistant turn, and Claude can build on that earlier reasoning only when your code includes those blocks in later requests. Returning a block doesn't guarantee that it gets used, though. A feature called preserved thinking determines which of the returned blocks the model can use. On models that have it, such as Claude Opus 5.5, Claude Sonnet 5.5 and Claude Haiku 5.5, each block is tied to what came before it, to the model and, for some models, to the account. Send assistant turns back exactly as the API returned them.